**Deleting media without opening it**

Object versions under `media/*` and `safeguards-data/media/*` in a customer's Enterprise Frontier Safeguards (EFS) Amazon S3 bucket can be removed for good by a role that can neither read nor write objects and holds no KMS actions. It finds versions with `s3:ListBucketVersions` and removes them with `s3:DeleteObjectVersion`, both limited to those prefixes. In the Terraform setup file the two grants are the statements `ListMediaVersions` and `HardDeleteMediaVersions`, and they belong to the media-erasure role.